`allowed_callers` is the tool field to check when a slow custom tool should be async in the Claude Messages API. With this value, or with the field left out, Claude calls the tool directly, and a direct call can be async:

```json
"allowed_callers": ["direct"]
```

A call made by code that Claude wrote (programmatic tool calling) can't be async. Answering such a call with `status: "running"` returns the 400 error ``a `tool_result` for a call made by a program``.